**Q: My Claude Cookbooks contribution records benchmark results from `claude-opus-4-8`, and the file explains that the model is pinned for that reason. Will `model-check` still push me to upgrade?**

It shouldn't. The `model-check` command in anthropics/claude-cookbooks gives `claude-opus-4-8` as an example of a superseded model, meaning one that is still served while a newer model exists in the same family. For superseded models, Claude's default is to recommend updating to the latest model in that family.

The exception applies when the file pins the model for a documented reason. The command names three: pricing tables, recorded eval or benchmark results, and model-specific billing behaviour. In that case Claude is told to "note the pin and move on". Recorded benchmark results with a documented pin fit the exception.